Audio-plugin developers often spend a whole afternoon with one company's pair-programming tool, shaping a reverb effect message by message. The product manager hears two things: users like how well the assistant keeps the thread over hours, and session costs run high. He wonders whether these are separate matters.

They can share one cause. Claude Opus 4.8, the model behind the tool, reasons more after user turns. In long interactive coding sessions this can improve long-horizon coherence (staying consistent across extended work), instruction following, and coding capability. The price is greater token usage.

So the extra tokens are one side of a trade-off, and the manager should budget for them wherever back-and-forth is the point of the product. Where it isn't, reducing the required interactions, with `xhigh` or `high` effort, is the way to get both performance and token efficiency.